A plant's average OEE (Availability × Performance × Quality) can fall, and a maintenance crisis can appear that does not exist, simply because a machine with no data was scored at 0%. Missing data and zero OEE are different things. The sanity check that guards against this error, confirming that every planned asset appears in the output, is named the likeliest of five to be got wrong by `reference/oee.md`, the OEE reference of the daily-production-report skill in the Claude for Manufacturing plugin.